**My key has `write:claude_tag` but no `read:plugins`. Surely it can't put a plugin into a Claude Tag Bundle without that second scope?**

It can. In the beta Claude Tag API, open only to Claude Enterprise organizations, an Enterprise Admin API key holding `write:claude_tag` and nothing else is sufficient to add a plugin to a Bundle. A Bundle is what gives Claude tools in the Slack channels and workspaces it's attached to.

The read scopes have separate jobs: `read:plugins` finds your organization's plugin IDs, and `read:claude_tag` reads a Bundle's plugin list. Neither is required for the change itself, so leaving them off doesn't stop the key from adding a plugin. Limit who holds any key with `write:claude_tag`.